**Telling official plugins apart in Claude Code analytics**

So that an official plugin's analytics can be attributed to it, each of its rows includes a `pluginId` of the form `<plugin>@<marketplace>` and a name derived from that id. The derivation takes the id's first half, lowercases it, joins its words of letters and digits with a single `_`, and cuts it at 48 characters, falling back to `unnamed` when there are none. Features then appear as `plugin_<name>__<feature>`, and events are sent the way a built-in's `<name>__<event>` is. Claude Code's built-in `telemetry` mod applies this naming.